`os.LookupEnv("ANTHROPIC_API_KEY")` is the default origin of the API key in the Anthropic Go SDK, the Go library for the Claude API. Because of this default, the constructor works with an empty argument list:

```go
client := anthropic.NewClient()
```

A program that prefers to hand over the key itself imports `github.com/anthropics/anthropic-sdk-go/v2/option` and passes `option.WithAPIKey("my-anthropic-api-key")` as an argument to `anthropic.NewClient`.